Three admins share the Claude settings at a cycling-apparel brand, and nobody remembers who shortened how long chats are kept. Their developer has been asking around in email and wants a lookup instead.

The Compliance API Activity Feed answers this with `claude_organization_settings_updated`, recorded when someone saves a change to a setting. A retention policy change by an admin appears there as a `data_retention_periods` update, and the activity's `actor` and `created_at` tell who saved it and when.

```bash
curl --fail-with-body -sS -G \
  "https://api.anthropic.com/v1/compliance/activities" \
  --data-urlencode "activity_types[]=claude_organization_settings_updated" \
  -H "x-api-key: $ANTHROPIC_COMPLIANCE_ACCESS_KEY" \
  -H "anthropic-version: 2026-10-21"
```

The key needs the `read:compliance_activities` scope. These entries are a history of saved changes, and they may not reflect today's configuration, because a default that Anthropic changes produces no activity. To learn what a setting is now, call the Get effective organization settings endpoint.